**Are Haiku 5.5 thinking blocks portable? A partner team has its own account and wants to continue conversations we generated.**

Only if their account is linked to yours. A `thinking` block is the content block in a Claude API response that carries the model's thinking, and on Claude Haiku 5.5 these blocks are tied to their origin. They work in the account that produced them and in any account linked to that one, and nowhere else. If the partner team's account has no link to yours, thinking blocks from your Claude Haiku 5.5 conversations won't work in their requests. The way to continue those stored conversations is to replay each one through the account that originally produced it, which in this case is yours.